An agent that should inspect a product catalog without changing it can be given read-only access, because permissions are scoped when the connection is made. That is how Merchkit describes access control for its plugin in the Claude marketplace. According to the same listing, all Merchkit tools are scoped to a workspace and apply validation identical to that of the Merchkit API.